**Q: Three of us share one Windows login on a lab PC. If I export my Claude Desktop data to move to a new laptop, do I get only my own chats?**

No. In Claude Desktop connected to Claude for Government, the export zip file holds the Claude Desktop data of the Windows, macOS, or Linux account you're logged in to. People who log in to a computer with the same account share one history, so your zip file would hold your two colleagues' data as well as yours.

The export also covers only what's stored on the computer you export from. Work that lives on a different machine isn't in the file. Keep in mind that the zip file isn't encrypted, so anyone who has it can read everything inside.